**`NODE_EXTRA_CA_CERTS` for Claude Code TLS errors**

`NODE_EXTRA_CA_CERTS`, set to the path of a certificate authority (CA) bundle, fixes certificate errors that Claude Code raises while a curl test to the LLM gateway succeeds. Typical messages are `SSL certificate verification failed` and `Self-signed certificate detected`. The mismatch occurs because Claude Code's runtime isn't trusting the same certificate authority that `curl` uses, which is common behind corporate TLS-inspection proxies.

```bash
export NODE_EXTRA_CA_CERTS=/path/to/ca-bundle.pem
```